In Claude Managed Agents, Anthropic's beta harness for running Claude as an autonomous agent, server-side state is part of the design. Each session, a running agent instance at work on a task, is long-running and resumes cleanly after a pause. The service stores three things for it: conversation history, sandbox state and outputs. Because of that storage, the product is not currently eligible for Zero Data Retention, with self-hosted Claude Managed Agents as the exception. The same storage is why HIPAA Business Associate Agreement (BAA) coverage is not currently available for it.